Containers keep vanishing from the host at a comic-lettering studio. Each one starts, does a batch of pages for one conversation, and stops, so the developer considers wrapping it in a restart loop.

No loop is needed. In Claude Managed Agents (beta), a sandbox launched by a spawn script is meant to serve a single session. A spawn script is your own launcher, which the `ant` CLI poller calls once for each claimed work item. The sandbox image sets this entrypoint:

```dockerfile
ENTRYPOINT ["ant", "beta:worker", "run"]
```

On start, the sandbox reads its session details from environment variables such as `ANTHROPIC_SESSION_ID` and `ANTHROPIC_WORK_ID`. It handles that session and then exits. Claiming further work is the job of the poller on the host, `ant beta:worker poll --on-work ./spawn.sh`, which runs the script again to launch a fresh sandbox for the next item.